**Managed MCP servers and MCP tool call timeout**

Entries in **Managed MCP servers**, on the Enterprise Admin Console's **Connectors** page under **Desktop 3P**, are not added to Claude Code in the terminal. They still matter there: each entry's **Tool policy** applies to a plugin's MCP (Model Context Protocol) server that has the same name or URL. On the same page, **MCP tool call timeout** sets Claude Code's default time limit for an MCP tool call.